Lena is writing a cheat sheet for her brother, who has just connected his crypto exchange account to Claude. She keeps mixing up two groups of tool names that differ by a single letter and wants them written out correctly.

The plugin in question is OKX-Global-ATK-Simple, listed in the Claude marketplace with a read-only connector to the OKX exchange. Three of its tools start with dca:

```
dca_get_order_details
dca_get_orders
dca_get_sub_orders
```

Four others start with dcd:

```
dcd_get_currency_pairs
dcd_get_order_state
dcd_get_orders
dcd_get_products
```

Each group has its own orders tool, so dca_get_orders and dcd_get_orders are separate entries and the third letter is what tells them apart. Only the dca group has tools for order details and sub orders, and only the dcd group has tools for currency pairs, order state and products.